**Code tab activity missing from the Cowork OpenTelemetry collector**

*Q: Collector's configured for Cowork and events arrive fine, but nothing shows up from the Code tab in Claude Desktop. Misconfiguration?*

That's expected. The Cowork collector settings, which you enter under **Monitoring** in **Organization settings > Data and privacy** (OTLP endpoint, protocol, headers and so on), don't apply to Code tab sessions.

They do apply to every Cowork session that runs on a user's computer in Claude Desktop. For those sessions, OpenTelemetry monitoring requires Claude desktop app version 1.1.4173 or later, and monitoring is available on Team and Enterprise plans.